**Deploying design systems with MDM or a bootstrap server**

Admins who configure Claude Desktop on third-party (3P) through MDM or a bootstrap response deliver brand plugins with two keys. The marketplace, pinned to a complete commit and not a branch or tag, goes in `allowedPluginMarketplaces`. The plugins to treat as design systems, with the organization's default first, go in `artifactsDesignSystemPlugins`.

```json
{"allowedPluginMarketplaces": [{"source": "github", "repo": "acme/brands", "ref": "3f9c1a7be04d52816f0c9d3e8a7b64125de0f983", "credentialKind": "userGit"}], "artifactsDesignSystemPlugins": ["acme-design-system@acme-brands"]}
```

An MDM profile differs in format from this example, because it takes both lists as strings.